**Q: I return `null` from `canUseTool` when I have no opinion, thinking it falls back to a default. Now my TypeScript agent hangs forever. Why?**

`null` is not a fallback. In the Claude Agent SDK for TypeScript, the callback normally returns a `PermissionResult`, which the SDK writes back as the `control_response`. Returning `null` (Claude Code v2.1.199 or later) tells the SDK to skip that write. It is only for apps that have already sent the `control_response` over their own channel, echoing `requestId`. In any other case no response is ever sent, and because permission prompts don't time out, the tool call stays blocked indefinitely. Return an explicit decision instead:

```typescript
return { behavior: "deny", message: "No rule covers this call" };
```